`.type` is the name shared by four Claude API SDKs, those for Python, TypeScript, Ruby and PHP, for the property that holds the API error type string on a caught error. The string is a category name such as `"authentication_error"`. Java and Go differ: they offer the methods `.errorType()` and `.Type()`. In Ruby, the property is read inside a `rescue` clause:

```ruby
rescue Anthropic::Errors::APIStatusError => e
  puts e.type
```